**Pairing session: a new engineer's first calls to Claude's Rate Limits API**

*Priya:* I have an Admin API key in `ANTHROPIC_API_KEY` and the Anthropic Python SDK installed. How do I see what a workspace has overridden?

*Tom:* Give the workspace ID to the workspace list method. It calls `/v1/organizations/workspaces/{workspace_id}/rate_limits`.

```python
import anthropic

client = anthropic.Anthropic()

for entry in client.organization.workspaces.rate_limits.list(
    "wrkspc_01JwQvzr7rXLA5AGx3HKfFUJ"
):
    print(entry.group.type, entry.models)
```

You don't need paging logic, because the loop requests more pages when it needs them.

*Priya:* Where does that ID come from?

*Tom:* There are two places. The List Workspaces endpoint returns the IDs, and the Claude Console shows them at `platform.claude.com/settings/workspaces`.

*Priya:* I called List Workspaces and the default workspace isn't in the result.

*Tom:* That is expected. It appears only when you pass `include_default=true`.

*Priya:* I only care about `claude-opus-5-6`. Can I add `model` to my workspace call?

*Tom:* No, the workspace endpoint doesn't take that parameter. It exists only on the organization endpoint, `/v1/organizations/rate_limits`:

```python
rate_limits = client.organization.rate_limits.list(model="claude-opus-5-6")
```

The value can be a model ID or an alias, and you get back just the entry that contains it.

*Priya:* What if I mistype the name? Do I get an empty list?

*Tom:* You get a 404 error, which is how the endpoint answers a string that matches no rate limit group. Every model that our organization has access to matches its group, so on a 404 you should check the string and whether we have access to that model.